**Q: Go SDK, remote MCP server. Every snippet I find is Python with `betas=["mcp-client-2025-11-20"]`. What's the Go equivalent?**

A: The Go SDK for the Claude API has a typed constant for it: `anthropic.AnthropicBetaMCPClient2025_11_20`. It enables the MCP connector, the beta feature in which Claude calls tools hosted on a remote MCP server directly from the Messages API while Anthropic makes the connection server-side.

You may also come across an older constant ending in `2025_04_04`. That one is deprecated, so pick the `2025_11_20` constant. The request still needs its two paired parameters: a server definition in `mcp_servers`, and an `mcp_toolset` entry in `tools` whose `mcp_server_name` matches the server's `name`.